An operations manager keeps an inventory of the add-ons his colleagues use with Claude, recording exactly what each one brings. A strategy team has asked for an industry research add-on, and he needs the precise names of its functions for his list.

The team's request is the IBISWorld plugin for Claude, and its marketplace page on claude.com shows eight tools. Two of the names begin with `fetch_`:

- `fetch_metadata`
- `fetch_chapters`

The other six begin with `search_`:

- `search_company`
- `search_industry`
- `search_industry_region`
- `search_procurement`
- `search_business_environment`
- `search_segment_benchmark`

He can copy these eight identifiers into his inventory under IBISWorld, the plugin whose listing offers financials, risk data and analysis on 50,000 industries.